The `additionalProperties` keyword has exactly one supported value in Claude API structured outputs (JSON outputs and strict tool use): `false`. It is also mandatory, and the requirement covers all objects in the schema, nested ones included.

```json
{
  "type": "object",
  "properties": {
    "place": {
      "type": "object",
      "properties": {"city": {"type": "string"}},
      "additionalProperties": false
    }
  },
  "additionalProperties": false
}
```

Setting the keyword to anything other than `false` is not supported.